The Windows staff at a video production company already sign in to Claude Desktop on 3P with their Microsoft work accounts through a system dialog. Now the editing team's Macs are joining. The systems administrator assumes that he should copy the Windows redirect address and paste in an ID again.

macOS needs a different entry. Sign-in through the OS identity broker, the operating system's Microsoft sign-in component, requires a redirect URI for each platform deployed, and the macOS one is a fixed string with nothing to substitute:

```text
msauth.com.anthropic.claudefordesktop://auth
```

He opens the Microsoft Entra ID app registration that the feature signs in against, goes to **Authentication**, and adds the string under the **Mobile and desktop applications** platform. The Windows URI, which contains the registration's Application (client) ID, stays in place beside it for the existing machines.